Python SDK 1.5.0 is the earliest Python version whose worker runs on the per-session work secret alone in a Claude Managed Agents self-hosted container. The matching minimums are 0.125.0 for the TypeScript SDK, 1.72.0 for the Go SDK and 1.32.0 for the `ant` CLI. Should the worker's error ask for the environment key, verify the installed version and `ANTHROPIC_WORK_SECRET`. Don't inject `ANTHROPIC_ENVIRONMENT_KEY`, because it gives access to every session in the environment.